Deployments in Claude in Microsoft Foundry judge the `speed` parameter by what the deployment supports, not by what the underlying model supports. An unsupported value produces an error. Claude Opus 5.5 supports fast mode, the higher output rate, yet a deployment of `claude-opus-5-5` refuses the value `"fast"`. Fast requests for that model belong on a deployment of `claude-opus-5-5-fast`, sent without `speed`.